An esports analytics service hands each match replay to its own helper agent. With a dozen matches this is quick. With a 60-match tournament, the lead agent works through them in waves.

The waves come from a limit in Claude Managed Agents (beta): a session holds 25 child threads at once, and each roster agent works in its own thread. A task with more pieces than that forces a roster into batches, so it always calls for a dynamic workflow run, where the server executes an agent-written program that runs many agents in phases and combines their results.

```python
multiagent={"type": "multiagent_20261001", "workflows": {"type": "enabled"}}
```

Alongside this Python setting, add a `system` prompt line telling the agent to start a run for full tournaments, list any existing replay agent in `workflows.predefined_agents`, and set a session budget. Amazon Bedrock doesn't accept this type.